A regulatory affairs specialist at a small device company has spent an afternoon reviewing the drafted parts of a trial protocol. Before running the last step, she wonders whether the final assembly will rewrite or add to the text she has just read.

It will not. In the clinical-trial-protocol skill, a Claude Code skill in the anthropics/healthcare GitHub repository, Step 5 (Concatenate Final Protocol) is a simple concatenation step, and no content generation occurs in it. All protocol content was generated earlier, in Steps 2, 3 and 4. Step 5 joins those outputs in order with one command:

```bash
cat waypoints/02_protocol_foundation.md waypoints/03_protocol_intervention.md waypoints/04_protocol_operations.md > waypoints/protocol_complete.md
```

The wording in the combined file is therefore the wording of the three earlier files.